**Charges land on an organization nobody expected**

Dana is a freelance data engineer with a personal Claude Pro subscription. Months ago she ran `ant auth login` for a side project, which saved an Anthropic profile, a named credential configuration file. She ignored an expiry warning in Claude Code, everything kept working, and now the side project's organization shows usage she didn't plan.

Claude Code can behave this way once a claude.ai login expires. If another credential is saved, such as an `ant auth login` profile, requests can use it instead, and they are billed to that credential's organization. To end the fallback, Dana runs `/login` and signs in to claude.ai again.

The fallback isn't guaranteed for everyone. On a Team or Enterprise plan, requests can still fail with `Login reached its time limit` or `Login expired` even when another credential is saved.